Pydantic Logfire offers production-grade AI and general observability, and Grafana Cloud is an open observability platform that is fully managed. Both are Anthropic partners for OpenTelemetry tracing and accept the OpenTelemetry Protocol (OTLP). Traces from the Claude API and the Anthropic SDK can be sent to either, where they can be used to debug failed or slow requests and to track token spend and latency.